**Turning memory off without editing the tool list**

Administrators of Claude Desktop on third-party (3P) can disable memory, the notes Claude saves about each user, for the whole organization without typing anything into `disabledBuiltinTools`. In the Enterprise Admin Console, they open **Capabilities** and turn off the switch labeled **Memory**. From Claude Desktop 20.3155.0 on, the in-app configuration window offers the same switch. Either way, `mcp__memory` lands in `disabledBuiltinTools` automatically, and devices on versions before 19.9903.0 still leave memory on.